Paused, in an unclear state, or possibly hours from finishing: a Claude Managed Agents (beta) workflow run in any of these conditions is not worth holding an edit for. The developer makes the change and labels it as inferred from events and threads, since the agent's plan went unread. Any other open run is treated differently. It should be allowed to end, after which the agent can be asked, in a paid turn, to print the dynamic workflow that it started the run with.